**Q: Teammate spawned from a subagent definition in Claude Code. Exactly which tools does it get?**

In Claude Code's experimental agent teams (enabled with `CLAUDE_CODE_EXPERIMENTAL_AGENT_TEAMS=1`), the starting point is the definition's `tools` list, and the teammate is limited to it with a few additions:

- Read, Write, and Edit are included when the definition has persistent memory enabled.
- `SendMessage` is added for an in-process teammate, the kind you view through the agent panel instead of a separate pane.
- `TaskCreate`, `TaskGet`, `TaskList`, and `TaskUpdate` are also added for an in-process teammate when the session has the Task tools.

An in-process teammate can therefore end up with more tools than its definition lists, including the one it uses to message other agents.